What was asked, how far the work got, what turned up, what remains and what the user prefers: a summary standing in for a whole Claude API conversation can capture all five. Anthropic's example notes 52 files analyzed and a preference for markdown format with the executive summary first, filed under the Markdown headings `# Task Overview`, `# Current State`, `# Important Discoveries`, `# Next Steps` and `# Context to Preserve`. It illustrates client-side SDK compaction, the TypeScript and Ruby tool-runner feature that is deprecated in favor of server-side compaction.